A travel-booking company tests Claude's link to its internal fare server with Docker Compose, then moves to Kubernetes with Helm. The developer has working settings and a certificate file, but can't tell where either belongs in the new deployment.

The settings are the fields of `mcp-proxy`, the proxy in the Claude Enterprise MCP tunnel stack that connects to MCP servers. The certificate file is the CA bundle that verifies `https://` routes. Each has a place that depends on the deployment.

On Docker Compose, the fields go in `config/mcp-proxy.yaml`, and the bundle is a read-only bind mount on the `mcp-proxy` service.

On Helm, the fields go under `gateway.config` in `values.yaml`, and the bundle is mounted with `gateway.extraVolumes` and `gateway.extraVolumeMounts`.

To migrate, the developer indents the fields under `gateway.config`, defines the volume and its mount, and sets `upstream.tls.ca_file` to the bundle's path in the container.